**MCP tunnel connect tokens**

A connect token for a Claude Enterprise MCP tunnel lets any tunnel client that connects with it receive any request for the tunnel. An Owner creates it on the tunnel's page in claude.ai under **Connect tokens**, clicking **Create connect token**, entering a name, and selecting a lifetime under **Expires in**. The token is shown once, so the Owner copies it and records when it expires. For another install of an existing tunnel, the Owner opens that tunnel's page instead of creating a tunnel, and names the new connect token for that install.